**Q: Our project instructions for Claude Code have grown into one giant file. Can I break them up by topic, and maybe only load some for certain files?**

Yes, use the `.claude/rules/` directory, which holds project instructions split into topic files. When each rule loads depends on its frontmatter, the metadata block at the top of the file. A rule without `paths:` frontmatter loads at session start. A rule with `paths:` frontmatter loads on demand, for files that match. Leave `paths:` off instructions that should always be present, and add it to those that concern only some files. Like `CLAUDE.md`, rules are guidance that Claude Code doesn't enforce; for enforced behavior, use hooks or permissions.